A chess-coaching app reuses one Claude Managed Agents (beta) session per student. On the student's next game, the Python client finishes instantly and the position-analysis function is never called. The developer starts his event handler first and submits the game afterwards.

The handler is Anthropic's reference custom tool loop, and the order is wrong for it. That loop begins by reading the session history, and it ends at once if the last turn there is over. The previous game's turn is finished, so the loop exits before the new request exists.

Send the `user.message` event first, with `sessions.events.send`, and start the loop after that.

The habit is easy to carry over, because the simple streaming loop for custom tools uses the opposite order: there, `client.beta.sessions.events.stream(session.id)` is opened before the `user.message` is sent.